**I ran `prefix_diff.py --scan` on our codebase and got zero hits. So we're safe for preserved thinking on Claude Fable 5.2, right?**

Not on that evidence. The scan matches regular expressions, and an application can always write a history edit in a form those patterns don't recognize. An empty result proves nothing about whether your replayed thinking blocks pass the Claude API's check, which compares the system prompt, tools and earlier messages against each block's `signature`.

The reverse also holds: a hit is only a lead. Confirm it with the Claude API's own response, or by diffing consecutive captured requests:

```text
python3 shared/preserved-thinking-migration/prefix_diff.py captures/conversation-0001.jsonl
```

You can skip the scan entirely. You can't skip reading the code by hand: prompt assembly, tool declaration, history management, injection, modes, tools listed in the prompt, persistence, thinking handling and sessions.